**Q: Claude Tag admin here. My understanding is that an allowed domain in an access bundle is all or nothing, so allowing a site opens every URL on it. Can I narrow that down?**

That understanding predates the Claude Code 2.1.352 release (December 17, 2026). In that release, Claude Tag added path patterns to the allowed domains in access bundles. An admin can use a path pattern to allow only some paths on a domain instead of the whole domain.

For instance, if Claude Tag needs only one part of a site, you can allow the paths for that part and leave the rest of the domain out. This is an admin feature, and it applies to the allowed domains in an access bundle.